**Staging hold releases and price moves before they reach the storefront**

Releasing held seats, moving a price or running a promotion in the entertainment demo of anthropics/commerce-agents happens in two steps. The change is first staged, and it is then applied from a preview card to the seats on sale in the storefront. The surface that does this, and that also reports how every event is pacing, is the merchant portal of ACME Tickets.